A research director is reviewing a proposal for automated filings analysis. Reading one company's documents is only part of what she needs. She asks how the work gets graded, where shared knowledge is kept, and whether a summary can arrive every week.

"The Research Desk", a Code with Claude workshop in the `research-desk/` folder of the anthropics/cwc-workshops repository, includes a piece for each question. The workshop builds an SEC-filings research desk on Claude Managed Agents, where a head of research dispatches one analyst session per ticker.

Grading comes from outcome-graded scorecards. Shared knowledge goes in a shared memory store. The regular summary is a weekly memo deployment. The desk also uses sub-agent specialists and an edgartools Skill. These are workshop materials, and the repository states that it is not maintained.